More than 150,000 production assets tested continuously each week, thousands of validated high- and critical-severity findings weekly, and zero false positives: Wiz reported these figures from customer production, and Anthropic published them on May 21, 2026. Every finding came with proof that it was exploitable, plus business context drawn from the Wiz Security Graph. The tool doing this penetration testing was Wiz Red Agent, an AI-powered attacker that uses Claude Opus.